**Example uses of Claude projects**

Claude projects, self-contained workspaces with their own chats, knowledge and settings, fit many kinds of work. Examples include managing a new product such as an eco-friendly water bottle from ideation to launch, creating content that stays consistent across platforms, designing an educational course, tracking and planning personal finances, and managing a home renovation such as a kitchen update. In each case the project keeps the related information in one place for Claude to work with.